**`tools_added` and `tools_removed` in Claude Code status line JSON**

`tools_added` and `tools_removed` are counts that Claude Code adds to the `prompt_cache.last_miss_cause` object when the cause is `tools_changed`. That object, sent to status line scripts on stdin in Claude Code v2.1.260 or later, describes the likely reason for the most recent prompt cache miss. `tools_added` is how many tools were added to the request, and `tools_removed` is how many were removed from it.

```bash
input=$(cat)
ADDED=$(echo "$input" | jq -r '.prompt_cache.last_miss_cause.tools_added // empty')
REMOVED=$(echo "$input" | jq -r '.prompt_cache.last_miss_cause.tools_removed // empty')
```